The directory `samples/qt_libs/Qt/lib/` inside the Zoom Video SDK for Linux package holds libraries that the SDK needs. The Zoom plugin in anthropics/knowledge-work-plugins tells developers to copy them out of that folder and to add symlinks for those that carry version numbers. These bundled files are the Qt5 libraries, which the plugin's guide lists as a requirement of the SDK.